**Reference: the 13 tools of the Meridian AI plugin**

Meridian AI is a plugin in the Claude marketplace through which users query their deals, companies, documents and more from Claude. Its listing names 13 tools. Sorted by name, they fall into two groups: ten that begin with `search_` and three that do not.

| Search tool | Subject it covers |
|---|---|
| `search_companies` | companies |
| `search_deals` | deals |
| `search_document_content` | document content |
| `search_documents` | documents |
| `search_emails` | emails |
| `search_interactions` | interactions |
| `search_meetings` | meetings |
| `search_notes` | notes |
| `search_people` | people |
| `search_reports` | reports |

The remaining three tools are:

- `get_report_data`
- `list_filter_attributes`
- `whoami`

Two subjects appear in more than one tool name. Documents have a pair of search tools, `search_documents` and `search_document_content`. Reports appear once in each group, as the search tool `search_reports` and as the non-search tool `get_report_data`.

The three subjects named in the plugin's summary line, "Query your deals, companies, documents, and more," each have a matching search tool: `search_deals`, `search_companies` and `search_documents`. Other search tools name subjects that the summary line does not spell out, namely emails, interactions, meetings, notes, people and reports. The listing presents the tools in alphabetical order, opening with `get_report_data` and closing with `whoami`.